Choosing which model Claude uses in a connected Slack workspace takes one string, in either of two forms: a specific model's identifier, or the name of a model line. Only a model or model line that the organization is entitled to for Claude Tag qualifies, and passing null clears the choice. The Anthropic Terraform provider reads this string from `model` in the `settings` of `anthropic_beta_claude_tag_slack_workspace`.